**Q: I heard Tidio was working on having Claude learn from old support conversations. Is that right, and what else was on its roadmap?**

That's right. At the time of Anthropic's customer story, Tidio was developing self-learning loops in which Claude analyzes past interactions, extracts valuable knowledge and feeds it back into Tidio's knowledge base. CTO Marcin Gwizdała explained: "If a question and answer look repeatable, we extract it as knowledge and put it into the agent to create a continuously improving system." Tidio also aimed for 80% automation rates and wanted to expand into a comprehensive multi-channel help desk solution. These were goals and work in progress, not finished results.